# Onboarding memo: message threads in our Java invoice service

Our service extracts line items with Claude through the Java SDK's message thread helper. Message threads are a beta Messages API feature: the server keeps the conversation briefly, and we send only new messages each turn. A PHP and a Go team reuse this design, so their equivalents are noted.

**Typed results.** We create the helper with `thread(...)` and `outputConfig(MyClass.class)`, where the class describes the output. The format is chosen at that moment, and later turns cannot switch it. PHP's `send()` sets `parsed` on the text blocks when `outputConfig` names a model class. Go's `Send` unmarshals into the struct that `Params.OutputConfig.Format.Schema` points to. C# would use `client.Beta.Messages.Thread<T>(...)`.

**Cancelled uploads.** When a user cancels and we stop reading `thread.sendStreaming(...)` partway, we call `close()` on the stream so that the thread can take its next turn. PHP and Ruby also call `close()`. Go calls `Close`.

**Reading the outcome.** After a streamed turn completes, `thread.lastMessage()` holds the finished response (`$thread->lastMessage()` in PHP, `thread.LastMessage()` in Go, `thread.LastMessage` in C#). Do not use it to check for a refusal. After a refused turn it still holds the previous turn's response, and on a first turn it holds nothing. Look for `stop_reason: "refusal"` in the stream's events, or an old invoice's answer could be reported for a new one.

**Tool calls.** To let the SDK's beta tool runner work on the thread that we already have, call `thread.toolRunner()`. PHP uses `$thread->toolRunner()`, Go uses `thread.NewToolRunner(tools)`, and C# uses `thread.ToolRunner(tools)`.